**Financial admin in small businesses: the Qonto case**

Qonto is a medium-sized financial services company in the EMEA region. Anthropic's customer case study on Qonto reports that more than 600,000 businesses across eight European markets run their banking and bookkeeping on it. These customers are solopreneurs, freelancers, newly created companies and small teams, and few of them have a finance team.

Owners therefore do the paperwork themselves. Forrester's analysis for Qonto's customers put the cost of financial admin at up to 8 hours each month. Before Qonto had agents, an owner running payroll finished the month with 15 or 20 pay slips and made one manual transfer for each. Client lists sat in a CRM or a spreadsheet, so every invoice was re-keyed into Qonto one at a time. A second loss concerned insight: cash flow was tracked in hand-built spreadsheets, while the data in the account went unused for decisions.

In late 2025, Qonto's AI Lab, a team of 15 people, built AI agents into the Qonto app to take over the repetitive parts of this work, namely preparing payroll transfers, drafting invoices and answering questions about the numbers. The most complex work of these agents runs on Claude, which Qonto reaches through Amazon Bedrock, with AWS as the partner.

The lab set two goals for users, and each goal became an agent that lives in the app and runs on Claude. The operator agent exists to save time on admin and finance tasks. The analyst agent exists to turn a customer's Qonto data into insight, which it does by answering questions about past and present transactions.